**The viability gate: five conditions for a Claude Managed Agents config**

The viability gate is a clause-by-clause review of a job against its Claude Managed Agents config, done before the config is used. It passes when all five conditions hold:

- Each action maps to an enabled tool or MCP server. Opening a PR takes the GitHub MCP server, and online lookup takes `web_search` or `web_fetch` with `enabled: true`.
- Each MCP server and repo mount has its credential.
- Each external host is reachable under the chosen networking.
- Each referenced file, repo or dataset is mounted.
- "Done" is checkable.

Resolve any gap first.